**Unsetting `ANTHROPIC_API_KEY` and `ANTHROPIC_AUTH_TOKEN`**

`ANTHROPIC_API_KEY` outranks federation, and so does `ANTHROPIC_AUTH_TOKEN`. In Linked billing (beta, Claude API), SDK and CLI code authenticates as the developer's operator service account through federation settings in environment variables, so both variables have to be cleared in that environment:

```bash
unset ANTHROPIC_API_KEY
unset ANTHROPIC_AUTH_TOKEN
```

`ANTHROPIC_AUTH_TOKEN` does have a use: it holds the service account's access token for cURL requests to the Claude API, and it should be set only where those cURL requests run.